One measurement is enough for a team that is comparing Fable and Mythos versions for the same prompt. The token count taken on any of Claude Fable 5, Claude Fable 5.1, Claude Fable 5.2, Claude Mythos 5, Claude Mythos 5.1 or Claude Mythos 5.2 applies to the remaining five without recounting. The reason is a common tokenizer, the component that converts text into tokens, which first arrived with Claude Opus 4.7. The equivalence stops at older models: anything before Claude Opus 4.7 needs its own call to `messages/count_tokens`.